A silent invalidator, in Claude API prompt caching, is something that changes a request's prefix without the developer noticing. Caching is a prefix match, so any changed byte invalidates everything after it. Typical culprits are `datetime.now()` or a UUID in the system prompt, unsorted `json.dumps()` output, and a tool set that varies from request to request. Its symptom in the Python SDK is a cache read count that stays at zero across repeated requests meant to share an identical prefix.

```python
print(response.usage.cache_read_input_tokens)  # 0 on every repeat: look for an invalidator
```